Translator A is one of the dual translators in the stress-test bakeoff of Anthropic's Claude Code Migration Kit (`prompts/03-stress-test.md`), where two agents port the same files in separate contexts and separate workspaces. A works in a throwaway worktree on a branch that never merges. It follows the migration rulebook to the letter and cites the rule behind every nontrivial choice. Where the rulebook says nothing, A flags the silence inline and does not invent policy.